**Worked Example: A Final Bid Letter**

Suppose a banker running a sell-side M&A process has received first-round indications of interest (IOIs) and now needs a final bid letter, also called a second round letter. The banker uses the process-letter skill from the Investment Banking plugin in Anthropic's anthropics/financial-services repository, which lists eight requirements beyond the IOI.

The letter provides the draft purchase agreement (SPA/APA) and asks each buyer to return a markup. It states that committed financing letters are required. It specifies which confirmatory diligence is expected on the remaining items. For any exclusivity period, the letter sets out its duration and conditions.

Four more requirements follow. A regulatory analysis addresses antitrust filing requirements and the timeline for them. Key personnel terms take in employment agreements, compensation and rollover equity. One passage clarifies what is binding at this stage and what is non-binding. Another gives the evaluation criteria, telling buyers that bids will be assessed on price, certainty, speed and fit.

Two reviews remain once the draft is complete. The skill says to coordinate with legal on any representations or commitments in the letter, so the banker takes those passages to legal. The draft also goes to the client, who should review and approve it before it is sent and may want to adjust its tone or terms.